# The check approved it, but the loader choked on it

A community theater's agent looks up script licensing pages. Its address check puts `https://` in front of `example.com` and approves it, yet the browser wrapper then receives plain `example.com` and fails to load it.

The browser toolset in Anthropic's Python and TypeScript SDKs (beta) hands the driver's `navigate` member the URL as Claude wrote it. Any normalizing done inside the URL policy, the function that approves or refuses addresses, does not change that value, so it may lack a scheme. Anthropic's example has both the policy check and `backend.goto`, the driver's own page loader, add `https://`, so they treat the address alike:

```python
import re

SCHEME_PREFIX = re.compile(r"[a-z][a-z0-9+.-]*:", re.IGNORECASE)
with_scheme = url if SCHEME_PREFIX.match(url) else f"https://{url}"
```

The SDK doesn't check schemes itself, so the driver must refuse ones it doesn't intend to open, such as `javascript:` and `file:`.